**Has Anthropic published anything on getting an enterprise AI project past the pilot stage?**

Yes. On September 14, 2026, Anthropic published an article titled "Deploying AI from pilot to production." It is filed under the Perspectives category and associated with the Claude Enterprise product. The article introduces a guide that Anthropic wrote with Accenture. That guide shares seven considerations for taking enterprise AI from a pilot into production, along with the decisions that leadership needs to make to get there. The article itself is a short introduction, listed at a three-minute reading time, and it points readers to the full guide.